`user.custom_tool_result` is the event a Claude Managed Agents client sends to resolve a custom tool's call, which the session emits as `agent.custom_tool_use`. It has a counterpart for a different situation: `user.tool_confirmation` resolves a tool call whose `evaluated_permission` is `ask`. Each pending call needs the event that matches it. If the event stream drops while either kind of call is pending and the reconnected client never sends the resolution, the session deadlocks.